**Q: In Claude Desktop on 3P, can we put an expiry on the approvals that users give to scheduled tasks?**

For some approvals, yes. The `mcpScheduledTaskApprovalLifetimeDays` configuration key in Claude Desktop on third-party (3P) sets how many days a scheduled task's approvals of connector tools and of file deletion last. Under such a limit, a connector tool's prompt offers an option such as **Allow for 7 days**. The file deletion prompt in the Claude tab offers your number of days in place of **Allow for 30 days**.

The key doesn't cover every approval. For example, a lasting approval for built-in tools, which can cover a shell command, a file path, or a website, has no time limit.